**Saving a cited Claude answer as one string plus its references (Python)**

A database row may need the full answer in one column and its evidence in another. The Claude API does not return that single string when citations are on. It splits the answer into several `text` blocks inside the response `content`, so the application joins them in order. Evidence lives in each block's `citations` list, and connective blocks such as ". The custom document mentions " omit that key entirely.

```python
# content: the response's "content" list as parsed JSON
answer = "".join(block["text"] for block in content)
evidence = [c for block in content for c in block.get("citations", [])]
```